**Will I end up with duplicates if I resubmit batch items?**

*My plan: whenever schema compilation is throttled, I resend the affected structured outputs requests in a fresh batch. I assumed they fail immediately, the way direct calls do.*

That assumption doesn't hold for batches. A direct request with a JSON output schema can return a 429 `rate_limit_error` (code `schema_compilation_rate_limit_exceeded`) or a 529 `overloaded_error` before Claude runs, and retrying is then up to you. When a request in a batch gets either error, the Claude API retries it on its own and keeps doing so until the batch expires.

Resending while the first batch is still live would mean submitting work that the API is already retrying. The batch's expiry is the point where those automatic retries stop.